**`version.id` and `version.operation` in an audit loop (Python)**

`version.id` and `version.operation` are two fields available on each item returned by the version listing of a Claude Managed Agents memory store (beta). Printing them gives a compact log of one memory's changes, because every mutation creates a version. The loop meets the newest version first. Passing `memory_id` restricts the store's history to the chosen memory.

```python
versions = client.beta.memory_stores.memory_versions.list(store.id, memory_id=mem.id)
for version in versions:
    print(f"{version.id}: {version.operation}")
```